To ask `claude-opus-5-6` for a revenue chart drawn by a remote Model Context Protocol (MCP) server, a Python program needs three things beyond an ordinary message: a server definition, a toolset entry naming that server, and the beta that enables tool images. With the Anthropic Python SDK and the MCP connector (beta), these go in `mcp_servers`, `tools` and `betas` of `client.beta.messages.create`. Substitute a real chart-capable server's URL and token.

```python
client = anthropic.Anthropic()

server = {
    "type": "url",
    "url": "https://example-server.modelcontextprotocol.io/sse",
    "name": "example-mcp",
    "authorization_token": "YOUR_TOKEN",
}

response = client.beta.messages.create(
    model="claude-opus-5-6",
    max_tokens=4096,
    betas=["mcp-client-2026-11-21"],
    mcp_servers=[server],
    tools=[{"type": "mcp_toolset", "mcp_server_name": "example-mcp"}],
    messages=[{"role": "user", "content": "Chart our revenue by quarter."}],
)
```